The URL is the only thing the Claude API compares when it pairs a vault credential with the MCP server of a Managed Agents agent. Two settings therefore have to agree in a configuration for the beta Anthropic Terraform provider. One is the URL in the agent's `mcp_servers` entry, and the other is the credential's `mcp_server_url` argument.

```hcl
# Use this same variable for the URL in the agent's mcp_servers entry
mcp_server_url = var.mcp_url
```